While building an internal bot that tidies up spreadsheets for a finance team, a developer reads that each session on self-hosted Claude Managed Agents (beta) can come with its own credential. Her setup is a single process on one machine, and she wonders whether she has to write code to hand that credential over.

She doesn't. The credential is the `secret` that Anthropic can attach to a work item claimed from the environment's queue. A worker that both claims and runs sessions in one process passes the secret along itself. Two examples are the SDK's `EnvironmentWorker` started with `run()` (`Run()` in Go) and the `ant` CLI command below, without `--on-work`:

```bash
ant beta:worker poll
```

Forwarding becomes her job only when her own code sits between the claim and the worker. That happens if she later adds a spawn script or claims work with an SDK poller.